**Where each piece of a v2 MCP server belongs**

Code that talks to the upstream API, along with its error messages, goes in `src/api.ts`. Tools are grouped by domain under `src/tools/`, with one `registerXxxTools(server)` function for each domain. The constants `API_BASE_URL` and `CHARACTER_LIMIT` sit in `src/constants.ts`, while the `createServer()` factory and the choice of transport sit in `src/index.ts`. The self-check client is `scripts/smoke.ts`, and the build lands in `dist/`, entered through `dist/index.js`. This arrangement comes from the Node/TypeScript guide for v2 of the MCP (Model Context Protocol) TypeScript SDK in Anthropic's mcp-builder skill.